**`ask()` called twice on one history (Claude API, Python SDK)**

`ask()` in Anthropic's inventory agent is a helper that appends a question to a shared `messages` list and loops until Claude stops calling tools. Since the list is defined outside the function, a second call continues the same conversation, with the first turn's thinking blocks already in place. No other code changes.

```python
def ask(question: str) -> None:
    messages.append({"role": "user", "content": question})
    while True:
        response = send()  # calls client.messages.create with messages
        messages.append({"role": "assistant", "content": response.content})
        if response.stop_reason != "tool_use":
            break
        ...  # run the tools, append their results


ask("Will product MUG-7 sell out before a reorder lands?")
ask("How about MUG-9? Can both share one order?")
```